`/optimization-review` is a command in Windsor.ai for Social Ads, the Claude marketplace plugin made by Windsor.ai. It performs a read-only review of every connected ad account and ends in a numbered list of proposed changes. Windsor.ai's listing describes it as "safe to run as a scheduled task because it never applies anything".

```
/optimization-review
```